**Q: What can a Claude Code cloud session reach on the network if nobody has configured anything?**

By default it connects to Anthropic's trusted list, which includes package registries, GitHub and cloud SDKs. That is the description in Anthropic's enterprise guide to securing coding agents (November 23, 2026).

The alternative is the network access that organization Owners set on each shared environment, meaning a cloud environment whose settings members can't change. One condition matters when relying on that control: three kinds of traffic aren't limited by it. Connector traffic, GitHub traffic and Anthropic API traffic fall outside the network access setting on a shared environment.